**How Claude Turns Input Text into Output Text**

When a request reaches the Anthropic API, the model named in it, for example `claude-haiku-4-5`, works through four main stages in order: tokenization, embedding, contextualization, and generation.

**Tokenization.** Claude begins by breaking the input into smaller chunks called tokens. A token can be a whole word, part of a word, a space, or a symbol. Treating each word as one token is a convenient simplification for learning the process, but real tokens do not always line up with words.

**Embedding.** Every token is converted into an embedding, which is a long list of numbers representing all possible meanings of that word. An embedding works like a numerical definition that captures semantic relationships. The word "quantum" shows why one list has to cover several senses. It can mean a discrete unit of physical quantity, refer to concepts in quantum mechanics, describe something extremely small or subatomic, or point to quantum computing applications.

**Contextualization.** The surrounding words decide which sense applies. Claude refines each embedding using its neighbors, adjusting the numbers to highlight the most likely meaning in context. In the question "What is quantum computing?", the word "computing" is part of the context that shapes the embedding for "quantum".

**Generation.** The contextualized embeddings pass through an output layer, which calculates a probability for each possible next word. Claude selects a word, appends it to the sequence, and then repeats the entire process to produce the word after it. A response is therefore built one step at a time, and each selected word becomes part of the sequence used for the next selection.